**`CLAUDE_CODE_ENABLE_TELEMETRY`**

`CLAUDE_CODE_ENABLE_TELEMETRY=1` enables OpenTelemetry (OTel) data collection for metrics and logging in Claude Code. It is required before you configure OTel exporters. Set the variable in your shell, in user settings, or in managed settings. Claude Code ignores it in project and local settings, so placing it there does not enable collection.

```bash
export CLAUDE_CODE_ENABLE_TELEMETRY=1
claude
```